**Token accounting for `cited_text`**

`cited_text`, the field of a `search_result_location` citation that repeats the full text of the cited blocks, is excluded from output tokens in the Claude Messages API. Citations of `search_result` blocks cover whole text blocks, so the field can be lengthy: a short answer that cites a block several paragraphs long returns all of those paragraphs. However much text the field holds, it is not counted toward the output tokens of the response.